**`@JsonClassDescription` and `@JsonPropertyDescription` on an input class**

`@JsonClassDescription`, placed on an input class, becomes the description of a Java tool. `@JsonPropertyDescription`, placed on each public field, describes that parameter. The input class is the one a `BetaRunnableTool` uses in the Claude Java SDK's tool runner, a beta helper that executes the tools Claude calls. Both annotations are imported from `com.fasterxml.jackson.annotation`.

```java
@JsonClassDescription("Add two numbers together")
static class CalculateSum {
    @JsonPropertyDescription("First number")
    public double a;

    @JsonPropertyDescription("Second number")
    public double b;
}
```